# Reference card: design-space-explore terms, triggers and inputs

design-space-explore is a skill in the Claude for Manufacturing plugin that produces CAD variants of an existing model in Autodesk Fusion.

**Key term.** A *design space* is the range of possible designs for a part. It is limited by what may be varied (wall thickness, rib count, hole pattern, material) and by what must be satisfied (envelope, mass, load, cost, manufacturability).

**Phrases that call for the skill.** It is intended for requests such as "generate variants," "run a parameter sweep," "explore the design space," "try different wall thicknesses," and "vary this and see what happens."

**Inputs**

| Input | Where it comes from | Form |
|---|---|---|
| Base model | The open Fusion desktop document | Live CAD connection |
| Parameters to vary, with ranges | The engineer | Conversation |
| Constraints | The engineer and the trade study definition | Conversation or document |
| Trade study targets and criteria | The `trade-study-report` skill's definition, or a document in M365 | Document |
| Prior variants and results | M365 | Documents |

**Generation mechanism.** Once a parameter set is confirmed, the skill applies it to the existing model and then checks that the model regenerated without error. The steps are open, save-as-new, apply and untouched-check, and they are written up in `reference/adapt-prior-model.md`. This mechanism is shared: the `rfq-to-quote` skill relies on it when adapting a prior part's model.